An agent on a self-hosted Claude Managed Agents server can't fetch a link that appears nowhere except its system prompt, a file, or the result of an MCP tool. The remedy is to include that link in a user message. This follows from a rule of the `web_fetch` tool, which retrieves only URLs that originate in user messages, custom tool results, search results or previously fetched pages.